**Q: What's the "coordinator" in a Claude project?**

The coordinator is the main chat that each new Claude project has on Team and Enterprise plans, under the redesign that Anthropic announced in beta on November 30, 2026. A member describes the work there, and Claude helps manage it and guide it to completion by creating threads, which are the separate pieces of work that run in parallel within the project. There are two ways to stay involved. The member can follow progress in the coordinator chat itself, or open any individual thread to direct the details of that piece.